Copying a working single-call request into a bulk job seemed like a two-minute change for the developer of a pet adoption site, who wanted Claude to write profiles for every animal overnight. The Go compiler rejected the pasted value as the wrong type.

The overnight job uses Claude Platform's Message Batches API, which processes Messages API requests asynchronously. In the Go SDK, the `Params` field of each batch request has the type `anthropic.MessageBatchNewParamsRequestParams`, not `anthropic.MessageNewParams`. Most fields are the same in both, so the values largely move across once the type name is changed:

```go
req := anthropic.MessageBatchNewParamsRequest{
    CustomID: "pet-42",
    Params: anthropic.MessageBatchNewParamsRequestParams{
        Model:     "claude-opus-5-6",
        MaxTokens: 16000,
        Messages: []anthropic.MessageParam{
            anthropic.NewUserMessage(anthropic.NewTextBlock("Write an adoption profile for a calm senior beagle")),
        },
    },
}
```

The overlap is not complete, so any less common field from the single-call version deserves a check against the batch type.